Who can use Claude Opus 5.6 in AWS GovCloud (US) is one question to settle ahead of a migration. Another is whether the account turned on data retention for a different model in the past, because that earlier choice can carry over to Claude Opus 5.6, which has a 30-day retention requirement except for organizations eligible for zero data retention. For both reasons, a team should read about data retention on Amazon Bedrock before it makes the switch.